The set of migration guides for Claude Platform consists of four documents. Each explains how to move from previous Claude versions to the latest models:

- Claude Fable 5.2 and Claude Mythos 5.2 migration guide
- Claude Opus 5.6 migration guide
- Claude Sonnet 5.6 migration guide
- Claude Haiku 5.5 migration guide

Because the first guide handles two models, the four documents account for five models in total.